`granted` stores past approvals in the example `confirm` callable for Anthropic's beta browser toolset. The TypeScript key joins the member name, page URL and escaped input (`detail`); Python uses a tuple of the same three:

```typescript
if (scheme !== "http:" && scheme !== "https:") {
  return askUser(question); // no web origin: ask every time
}
const key = `${name} ${page} ${detail}`;
if (!granted.has(key) && (await askUser(question))) {
  granted.add(key);
}
return granted.has(key);
```

A remembered yes therefore applies only to that exact input on that page. Tabs with no URL or a different scheme lack a web origin and are never remembered. `askUser` is your own prompt function.